The Cyber Verification Program (CVP), Anthropic's program for verified security professionals, answers applications by email. The message contains either a decision or a request for more information. Applicants can also look up their status themselves: sign in to the Verification Portal, open Programs, and choose "Cyber Verification Program." Each application type other than Specialized Access has a target review time, and when a review runs past its target, there is no need to reapply or to contact support.